# Questions an administrator asks before scheduling mTLS rotation for Claude Code

Claude Code can authenticate with mutual TLS (mTLS), presenting a client certificate and key. Rotation means replacing those two files at their existing paths.

**Does the new certificate take effect the moment I copy it in?**
No. Claude Code doesn't monitor the files. It presents the new pair on the retry after a qualifying connection failure (v2.1.232 or later) or on the first request after it applies settings, whichever comes first.

**How late can I rotate?**
Do it while the current pair is still valid, so that the next startup doesn't load a pair that has already expired.

**Will developers have to restart?**
That depends partly on the gateway. A connection reset or a rejected TLS handshake in response to the old certificate makes Claude Code re-read the certificate and key. Requests that go on failing with an HTTP error after the files are replaced call for a restart.

**Does telemetry switch over too?**
Not without a restart. Claude Code keeps the certificate that its OTLP telemetry exporters loaded at first use, so the telemetry collector sees the rotated one only after Claude Code is restarted.

**Can I stop the re-read on connection errors?**
Yes, with this variable:

```bash
export CLAUDE_CODE_DISABLE_MTLS_RELOAD_ON_STALE_CONNECTION=1
```

Two occasions then remain for Claude Code to pick up rotated files: the next time it applies settings, and the next startup.